People who created their Claude account with a plus address need that full address entered. To admit an account registered as `name+test@example.com`, type `name+test@example.com`, because `name@example.com` counts as another address. Uppercase or lowercase letters make no difference, so `NAME+TEST@example.com` also works. These matching rules govern the **Test users** list of a Sign in with Claude app (beta) in the Claude Console.